Connecting data, automating complex processes and orchestrating work across the financial ecosystem are the three kinds of help that one Claude Marketplace vendor says it gives finance and accounting teams. The vendor directs its product at the Office of the CFO (chief financial officer) and describes it as the Agentic Financial Operations Platform for that office. The company making this self-description is BlackLine.